A company that makes warranty lookup software ships one product to customers on several clouds. Its code has a helper that decides how to hand a product manual to Claude, and the developer wants a short list of the places where the file's contents have to travel inside the request itself.

That list has three entries. These platforms accept only base64 sources for PDFs:

- Amazon Bedrock
- Amazon Bedrock (bedrock-runtime)
- Claude Models on Google Cloud (Google managed)

A base64 source carries the encoded PDF in the `data` field of a `document` block. For those three platforms, the Python helper should always build this shape and never a `file_id` reference to a Files API upload:

```python
import base64

with open("manual.pdf", "rb") as f:
    pdf_data = base64.standard_b64encode(f.read()).decode("utf-8")

document_block = {
    "type": "document",
    "source": {
        "type": "base64",
        "media_type": "application/pdf",
        "data": pdf_data,
    },
}
```

All models on the three platforms can process PDFs supplied this way.